**Breaking changes when using Claude from Rust**

Code that works with one release of the `anthropic` crate may need edits to work with a later one. The reason is the library's maturity level: Anthropic labels the Anthropic SDK for Rust as pre-release software and warns that breaking changes are possible while development goes on. The name for this stage is public beta, and it applies to the crate that Anthropic has maintained since version 0.1.0.